**Checking which programs an account belongs to**

Leon, a security researcher, was told that his claude.ai account had been accepted into the Cyber Verification Program. He has more or less lost the message, and he wants to confirm his enrollment from the terminal where he is already working.

Claude Code has a slash command for it. Version 2.1.335 (December 3, 2026) added `/access`, which lets a user view the verification programs their claude.ai account is in, and the Cyber Verification Program is one such program. In a Claude Code session, Leon types:

```
/access
```

He then looks for the program's name in what it shows. The command reports on a claude.ai account, so the account in question should be the one that was enrolled. If `/access` isn't recognized, `claude --version` shows whether his installation predates 2.1.335.